The default compaction prompt on Claude Opus 5.6 and Claude Sonnet 5.6 covers protected values. In threshold compaction (the beta `compact_20260112` edit of the Messages API, which summarizes older context automatically), it tells Claude to leave out values that the system prompt or system messages say not to reveal. It also says to keep the rule that protects each value, and it lets the summary include what the user shared. A custom `instructions` string replaces this default, so it should give the same directions.